Without downloading a dataset or writing analysis code, a person can explore Anthropic's data on how AI is actually being used in the economy. A plain-language question to Claude takes the place of those steps. What makes this possible is the Anthropic Economic Index connector in claude.ai, which is named for the index whose data it opens up from inside Claude.